**`workspaces.serviceAccounts.retrieve`, `update` and `remove` (Anthropic TypeScript SDK, beta)**

On `client.beta.organization.workspaces.serviceAccounts`, the beta methods `retrieve`, `update` and `remove` of the Anthropic TypeScript SDK handle one service account's membership in a workspace. They send GET, POST and DELETE, in that order, to `/v1/organizations/workspaces/{workspace_id}/service_accounts/{service_account_id}`. The service account ID is the first argument of each. `retrieve` and `update` return `BetaServiceAccountWorkspaceMember`, while `remove` returns `ServiceAccountRemoveResponse`.

```ts
client.beta.organization.workspaces.serviceAccounts.retrieve(serviceAccountID, { ...params }) // GET
client.beta.organization.workspaces.serviceAccounts.update(serviceAccountID, { ...params })   // POST
client.beta.organization.workspaces.serviceAccounts.remove(serviceAccountID, { ...params })   // DELETE
```